Six Claude Code sessions are open on Dmitri's workstation, and describing the right one each time ("the terminal doing the API work, not the other API one") has become tiresome. He wants to point at a session by name.

Cross-session messaging, the Claude Code feature that sends text between his sessions, accepts a mention for this, in Claude Code v2.1.232 or later. Dmitri types `@` and the first letters of the session's name, then picks it from the typeahead, much as he would @-mention a subagent:

```text
Let @api-worker know the schema migration finished
```

Claude Code inserts the mention, here `@api-worker`, and tells Claude which session it refers to. Because the target is already identified, Claude can send the message without first listing Dmitri's sessions.